Claude for Outlook, the Claude add-in for Microsoft Outlook, can depend on an organization's Microsoft 365 administrator in two ways. The administrator may need to let users install store add-ins, or deploy Claude for Outlook for them. Separately, features that look beyond the open email, such as triage, search, and free/busy lookups, need a one-time approval to read the mailbox. In some organizations only an administrator can give that approval.